Tomás maintains an expense-audit agent on Sonnet and plans to flip its effort setting from medium to low, reasoning that one notch down must be cheaper.

On the Claude API, that assumption needs measuring. Effort is a request setting, passed in the Python SDK as `output_config={"effort": "medium"}`. The Claude Cookbook notebook "Cost Optimization on the Claude API" (August 9, 2026) tested both levels on a Sonnet insurance-claims agent with prompt caching on. At medium effort, both trials passed 10/10 claims at $494 to $500 per 10,000 tasks. At low effort, the trials passed only 9/10 and 8/10, at $484 and $519. One low-effort trial therefore cost more than either medium trial while missing two claims.

Those figures come from one saved run of a nondeterministic agent. Tomás should test both levels several times on his own audits, recording accuracy beside cost, before he changes the setting.